**The Microsoft 365 connector never shows up in settings. Where do I start looking?**

*I pushed managed configuration for the local Microsoft 365 connector to Claude Desktop on 3P, but there's nothing in settings.*

A missing connector means Claude Desktop rejected its entry while parsing the configuration. Open the app's main log, `main.log`, and look for a line naming the dropped entry. The file is in the Claude Desktop logs directory:

- macOS: `~/Library/Logs/Claude-3p/`
- Windows: `%LOCALAPPDATA%\Claude-3p\logs\`
- Linux: `~/.config/Claude-3p/logs/`

Configuration parsing messages go to `main.log`. The connector's own file in that directory, `mcp-server-office365-builtin.log`, holds sign-in and Microsoft Graph errors. The causes of a rejection are an unrecognized scope name in `scope`, a missing `tenantId` or `clientId`, an invalid `sensitivityLabels` list, or a `url`, `transport`, or `command` field in the entry.